`ant auth logout --profile admin` does two things for the `ant` CLI profile named `admin`: it revokes the profile's tokens on the server, and it deletes the credential.

```bash
ant auth logout --profile admin
```

Run it after `org:admin` work on a Claude Console organization if your next admin session won't need that credential. Merely activating a different profile keeps the credential on disk. Substitute your own profile name if you signed in under another one.